A doctoral student named Amara topped up her Claude Pro account several times while writing her thesis. Afraid of losing money she had paid in, she built a spreadsheet of receipts and set calendar reminders by adding a year to each date.

Claude already tracks this for her. Her top-ups are usage credits, the pay-as-you-go balance that Pro, Max and Ultra subscribers use after reaching included limits. To see when they run out, she opens Settings and goes to the Usage page, where the expiration dates are listed. Anthropic also sends an email ahead of the expiry of purchased credits. Her own arithmetic could mislead her: credits bought before December 7, 2026 don't expire, later ones generally last 12 months, and dates differ in certain jurisdictions.